Claude Cowork can delegate parallel work. When a task breaks into independent parts, Cowork runs those parts at the same time instead of one after another. Researching five companies is one such task, and checking every contract in a folder is another. The behavior applies to parts that are independent of each other, and it is a Cowork capability that Claude Chat does not have.